**Q: After I update a Claude Tag Bundle credential through the API, do I just get an empty success, or is there something to parse?**

There is a body to parse. A successful request to Update Bundle Credential, a beta endpoint of the Claude API, returns HTTP 200 with the credential object. Its fields are:

- `id`
- `allowed_hosts`
- `auth`
- `bundle_id`
- `created_at`
- `display_name`
- `last_used_at`
- `path_prefixes`
- `read_only`
- `type`
- `updated_at`

The object describes a secret that the Bundle holds for an outside service. In Anthropic's example, the request sends only `display_name`, and the response shows the new name along with all the other fields. When a request fails, the response body carries the error code in `error.details.error_code`.